`anthropic-inventory-report-expiry` expires reports under `inventory/` after 14 days, and their noncurrent versions after 3, in a customer-held Amazon S3 bucket for Enterprise Frontier Safeguards (EFS). `anthropic-safeguards-inventory-report-expiry` does the same for `safeguards-data/inventory/`. The Terraform rules for retained data differ, since they have no `expiration` block:

```hcl
rule {
  id     = "anthropic-media-noncurrent-expiry"
  status = "Enabled"
  filter {
    prefix = "media/"
  }
  noncurrent_version_expiration {
    noncurrent_days = 3
  }
}
```

Current objects under `slab/`, `media/`, `safeguards-data/slab/` and `safeguards-data/media/` are therefore not aged out by lifecycle rules.